A controller facing month-end close has several analyses waiting and all the files sitting in one folder on her Mac. Cowork fits that setup. It is a way to use Claude in the Claude desktop app: she picks a desktop folder and gives Claude access to it, and Claude can then read, edit, and create files directly in that folder. For a finance team, Anthropic said, this means starting several analyses at once while steering Claude's thought process as it builds each deliverable. As of February 5, 2026, Cowork was a desktop-only research preview in beta on all paid Claude plans. It started with Mac, and Windows was described as coming soon, so a colleague on a Windows machine could not yet use it then.